**Q: I assumed I could change a teammate's role by setting `role` on the `anthropic_organization_user` data source in Terraform. Is that how it works?**

No. In the Anthropic Terraform provider, which is in public beta, `role` is one of five read-only attributes on the `anthropic_organization_user` data source, so it reports a value and can't be set. All five are Strings: `added_at` is when the User joined the Organization, `email` is the User's email, `id` is the User's ID, `name` is the User's name, and `role` is the User's organization role. The things you can supply are the two optional arguments, `user_id` and `find_one_by`, which identify or filter the User being read.